Sasha, a solo game developer, saw a thread in her Claude project stop at a usage limit late one evening. She set an alarm so she could nudge it along once the limit reset.

The alarm is unnecessary with the default settings. In Projects, a public beta on Pro, Max, Ultra, Team and Enterprise plans, Claude coordinates work from one project conversation and starts a thread per task. The setting **Continue threads automatically when usage limits reset** controls whether a thread, or the project conversation itself, that stops at a usage limit continues on its own when the limit resets. It is on by default.

To check it, Sasha opens **Project settings** from the gear in the project header and looks in the General section. If she'd rather not have stopped work continue on its own, she turns it off, and the change saves as she makes it.